**Turning to AI without knowing what you want**

A person who opens an AI tool for a creative project while still unsure what they want is making a mistake that Claude Academy's AI Fluency for Creative Work course singles out. Of the common pitfalls the course names, convergence and skill atrophy are the long-term pair. Going to AI with no clear idea of the goal is the one it calls the immediate pitfall.